Observing how Claude navigates a Skill is an iteration practice for authors of Agent Skills on Claude Platform. A Skill consists of a main `SKILL.md` file plus any bundled files that Claude reads as needed. The author watches real use for four signals: unexpected exploration paths, missed connections, overreliance on certain sections, and ignored content. Each revision of the Skill is then based on what was observed in practice, and not on the author's assumptions about how Claude would move through the files.